An on-call handoff can report toil as a real count when Claude Cowork sees every page in the rotation, which is what the optional PagerDuty connector provides. The story behind a slipped item or a 2am page often lives in chat and never reaches a ticket, so that context comes from team and on-call channels through the Slack connector. The record of planned, shipped and carried-over work for the sprint retro, along with the reasons for carryover, is read from the closed cycle by the Linear connector.